Hallucinated clauses and fabricated citations, meaning clauses and references that were made up, are two things that one legal drafting plugin for Claude says its documents do not contain. The basis it gives is that all of the wording in the output is drawn from the firm's approved precedents. This is the claim of the Claude marketplace listing for Smarter Drafter, made about the Smarter Drafter MCP.